`/matter-update`, the skill for logging matter developments in Anthropic's litigation-legal plugin, has a dedicated materiality prompt for strategy events, which cover a posture shift or a settlement offer made or received. The prompt reads: "Settlement activity often triggers materiality reclassification. Current: `[current]`. If the offer, counter, or acceptance moves exposure or shifts from contested to probable-and-estimable, reclassify." The placeholder `[current]` stands for the value that the matter's `materiality` field holds at the time of the update.